Four project questions can go to the user in one call: "Which programming language?", "Which test framework?", "Which CI/CD platform?" and "Which features do you need?". The first three take one answer each, while the features question sets `multiSelect: true` so that several options can be chosen. Afterwards the command follows the instruction "Process all answers together to generate cohesive configuration." This use of the AskUserQuestion tool in a Claude Code slash command is the "Multiple Configuration Questions" pattern (Pattern 2), from the command-development skill's interactive-commands reference in the plugin-dev plugin.